A product designer is sketching an interface for coworkers who each keep many AI helpers busy. Her first draft is one chat window, and testers lose track of things within minutes.

Bradley Axen, Head of AI Capabilities at Block, described this mismatch in an Anthropic interview dated October 8, 2026. Model orchestration, in which a frontier model such as Claude Fable 5 tackles a big problem and smaller models fill in details, had become a big part of how Block builds, and he argued that it requires new tools. Some tools are very single-conversation focused, he said, and the interface doesn't keep up with someone who has 45 agents working with them all the time. Block has multi-agent workflows in Buzz, its open-source workspace. Axen said Block thinks the future is multiple people talking to many agents, with the organization picking efficient models for routine tasks and frontier models for bigger problems.